**Atlassian connector for Claude: whose permissions, and is anything logged?**

Your own permissions, and yes. Every action taken through Atlassian's Rovo MCP Server, which is the Atlassian connector in the Claude marketplace, runs with your existing Atlassian permissions. When Claude edits a Jira issue or updates Confluence content for you, it does so with the access you already have in Atlassian. On logging, the marketplace listing states that "every tool call is recorded in your organization's audit log." The wording covers every tool call, so a lookup such as `getJiraIssue` is recorded just as a change such as `editJiraIssue` is.